"The Loops in Motion" is Part I of the exercises in "The 4D Framework" lesson of Claude Academy's AI Fluency for Creative Work. It steps through six moments with Maya as she develops a mini-comic. For each moment, the learner names the competency on display: Delegation, Description, Discernment, or Diligence. The exercise then shows how the inner and outer loops, the pairs these competencies form, nest.